**Answering "where is the pointer?" and "what is on screen?"**

Two numbers answer the first question and an image answers the second. When a model such as `claude-opus-5-6` uses the beta computer toolset through a TypeScript driver, a screen capture like `{ data: await this.display.pngBase64(), mediaType: "image/png" }` defines the pixel grid for its coordinates, and that object is a `BetaScreenshotResult` returned by `screenshot`. The pointer's `{ x, y }` pair is a `BetaComputerCursorPositionResult`, returned by `cursor_position`. `this.display` stands for your desktop wrapper.

```typescript
protected override async cursor_position(
  ctx: BetaToolsetCallContext,
  input: BetaComputerCursorPositionInput
): Promise<BetaComputerCursorPositionResult> {
  const { x, y } = await this.display.cursor();
  return { x, y };
}
```